**I've always used `chatTabEnabled` to keep our developers on Code only. Can I leave it in the profile forever?**

No. In Claude Desktop on 3P (third-party deployments), `chatTabEnabled` ("Allow Chat", since 1.13576.0) is the boolean that enables Chat for quick questions and drafting, and it is deprecated in favor of `desktopHome`. It is accepted until December 17, 2026. After that, releases that follow 4.4212 and its hot fixes ignore it, while earlier releases keep reading it.

On the releases that ignore it, people who had only Code get the Claude tab too, unless you set:

```json
{"desktopHome": "off"}
```

On those same releases, a device profile that holds nothing but settings past their deprecation date has no effect, as if it were not installed.